The Resend connector in the Claude marketplace can link an AI agent to the visual editor in the Resend dashboard. Two tools manage that connection:

```
connect-to-editor
disconnect-from-editor
```

The first connects to the editor and the second disconnects from it. The connector can also read a draft's content while collaborating on broadcasts (Resend's email campaigns) and on email templates.